**Briefing: How Quantium Uses Claude Internally**

*The company.* Quantium is an AI and data analytics firm headquartered in Australia. It has more than 23 years of experience building AI and data solutions for retail, consumer, financial services, government and health organizations, and it designs, builds and deploys AI agents for large-scale enterprise clients. The details below come from a Q&A that Anthropic held with Justin Spratt, Executive, AI Partnerships at Quantium.

*Reach.* Spratt said Quantium had rolled Claude Enterprise out to all of its 1,200 employees. Anthropic's customer story gives the figure as 1,200+ users and reports 91% weekly usage across the global workforce.

*Claude Code.* Six hundred of those users were on Claude Code, by Spratt's count. The group was not limited to engineers: it also covered data scientists, consultants and back office team members.

*Effect on development.* According to Spratt, Quantium's development lifecycle had become spec-driven rather than waterfall, meaning that work is driven by a specification instead of moving through a fixed sequence of phases. He said the shift came directly from how the company's engineers work with Claude day to day.

*Claude Cowork.* Cowork gives Claude access to a user's local files so that it can complete tasks autonomously, and it is aimed at non-technical knowledge work. Spratt said he used it himself for research summaries, for automated data flows, and to run a pass across his inbox to flag what he was missing. "It means I drop fewer balls," he said. He called demand for Cowork enormous and said that every CIO and CISO Quantium talked to was asking about it.